The advisor option in Claude Managed Agents (beta) gives a session's primary thread a model to consult in the middle of a turn, for example to plan an approach or to review work, while that thread continues doing the task itself. Pick it when a single agent should carry out the job and an advisor's judgment is wanted at key moments. The primary thread is the only one able to consult the advisor, consultations are billed at the advisor model's rates, and Amazon Bedrock has no advisor models.